The scan-changes recipe is what the ci-review skill of the Claude Security plugin for Claude Code follows for a pull request, treating it as a branch's changes. When the probe file `.git/claude-security-probe.json` gives a sha in `pull_request.merge_base`, the recipe is run with `--base <merge_base>`; otherwise the recipe's default base order applies. If the range has no changed files, the skill says so in one line and stops. It starts no later step until the recipe's redactor has finished.